Tenants email scanned leases to a rental-review agent, and the developer wants it to pull reference templates from a free static-site host. The quickest fix looks like a single wildcard entry covering that whole hosting domain.

In a Claude Managed Agents (beta) cloud environment, that entry would go in `allowed_hosts`, the list of hosts that code in the sandbox can contact under `limited` networking. It is a risky entry. A prompt injection, meaning instructions hidden in text the agent reads, could copy files out of the sandbox through any host the sandbox can reach, and anyone can publish content on a shared-hosting domain.

Two rules apply when filling the list. Include only hosts you operate or trust, and avoid `*.` wildcards and shared-hosting domains. Here the developer moves the templates to a host the company runs and lists that exact hostname.